**I'd like my Claude Managed Agents agent to talk to GitHub's MCP server. Where in the Java SDK do I put the server's address?**

Put it on the agent, at creation. `AgentCreateParams.builder()` has an `addMcpServer` method that accepts a `BetaManagedAgentsUrlMcpServerParams`, imported from `com.anthropic.models.beta.agents`. You give it a `name` and a `url`.

```java
import com.anthropic.models.beta.agents.BetaManagedAgentsMcpToolsetParams;
import com.anthropic.models.beta.agents.BetaManagedAgentsUrlMcpServerParams;

var agent = client.beta().agents().create(AgentCreateParams.builder()
    .name("GitHub Assistant")
    .model(BetaManagedAgentsModel.of("claude-opus-5-6"))
    .addMcpServer(BetaManagedAgentsUrlMcpServerParams.builder()
        .name("github")
        .url("https://api.githubcopilot.com/mcp/")
        .build())
    .addTool(BetaManagedAgentsMcpToolsetParams.builder()
        .mcpServerName("github")
        .build())
    .build());
```

This beta call in the Anthropic Java SDK also adds an MCP toolset, which points back at the server by the name `github`. Leave authentication out of the declaration. Credentials are stored in a vault, which the session attaches.